For a tattoo studio's consultation app, a developer sketches a two-step plan: send the client's reference drawing to Claude in one message, then follow with a second message asking about it. A single message can hold both.

In the Claude Messages API, a message's `content` can be an array of blocks, each with its own `type`. Anthropic's Python vision example uses one message with `"role": "user"`, places the image block first, and puts the question after it as a text block:

```python
messages = [
    {
        "role": "user",
        "content": [
            {
                "type": "image",
                "source": {"type": "url", "url": "https://example.com/drawing.png"},
            },
            {"type": "text", "text": "What is in the above image?"},
        ],
    }
]
```

The wording "above image" matches that order, since the picture precedes the text. The studio can swap in its own question, such as one about line style, and pass `messages` to `messages.create` with `model="claude-opus-5-6"`.